Noah uses Claude Code through Bedrock for long refactoring sessions. He would like to raise the effort for one hard step, but he hesitates in case the switch throws away the session's prompt cache.

Claude Code 2.1.347 improved `/effort` and `ultrathink` on Bedrock, Google Cloud and the Claude apps gateway. With newer models on those platforms, changing effort keeps the prompt cache, and `ultrathink` runs its turn at xhigh, an effort level.

That gives Noah two options. He can change the level with `/effort` in the middle of the session, or he can use `ultrathink` for the single difficult turn. Both improvements carry the same condition, newer models, so he should not assume them for a session on an older one.